`content_block_start` is the single streaming event that delivers an `advisor_tool_result`, the block containing the advisor model's guidance in the Claude API's beta advisor tool. The block is fully formed on arrival and no deltas follow for it. The executor model's output then resumes streaming as usual. Token counts for the consultation come separately: a `message_delta` event follows with an updated `usage.iterations` array that reflects the advisor's usage.